**Narrowing a long sessions list in VS Code**

When the Claude Code sessions list in VS Code's Activity Bar gets long, you can limit it to sessions in particular states, for example only those marked **Needs input** or **Working**, or only **Completed** ones. This works on Claude Code v2.1.271 and later. One side effect is that archived sessions stay hidden for as long as a filter is applied. The control is the funnel icon above the list, which opens the **Filter by status** menu with a checkbox for each state.